Zero extra system prompt tokens are used when a Claude API request provides no `tools` and has a tool choice of `none`. Once at least one tool is provided, the request's cost includes tokens beyond its ordinary input and output, even if `tool_choice` is still `none`. How many depends on which model handles the request and which `tool_choice` value is set. These tokens belong to the tool use system prompt, which the API includes automatically so that the model can use tools.